**Q: I write code all day and have only ever used one AI assistant at a time. Am I right that the Augment Code and Anthropic webinar on remote agents is about overseeing lots of agents at once?**

Yes. The on-demand webinar "Scaling development with remote agents: Best practices and deep dive with Augment Code" sets out to teach developers how to move from individual contributor to supervisor of AI engineering teams. In that role, a developer manages dozens of remote agents, which are AI agents running in the cloud. One of the listed topics, "Mastering the supervisor experience," covers best practices for managing 10+ AI agents simultaneously.